**A teammate told me that the Opsera DevSecOps plugin can actually stop a git commit from going through. True?**

Your teammate is correct. The Opsera DevSecOps plugin in the Claude plugin marketplace includes a pre-commit security gate. According to its listing, the gate runs automatically before git commits and scans your staged changes, meaning the edits you have marked for inclusion in the next commit. When those changes contain critical or high-severity issues, the gate blocks the commit. The stated purpose is to catch issues early, and because the gate is automatic, you don't need to run one of the plugin's slash commands to trigger it.